# Phrasebook: creating agents and sessions in Claude Managed Agents, by language

Agents, tools and sessions are already familiar ideas to anyone who has used the Claude Agent SDK. Claude Managed Agents (beta, header `managed-agents-2026-04-01`) keeps those ideas and moves execution out of a process that you operate and into Anthropic's infrastructure. Most of a migration is therefore translation: each SDK configuration object is matched to an API-side equivalent. Two calls carry much of that vocabulary.

| Client | Create an agent | Create a session |
| --- | --- | --- |
| Python | `client.beta.agents.create(...)` | `client.beta.sessions.create(...)` |
| C# | `client.Beta.Agents.Create(...)` | `client.Beta.Sessions.Create(...)` |
| Go | `client.Beta.Agents.New(...)` | `client.Beta.Sessions.New(...)` |
| Java, Rust | `client.beta().agents().create(...)` | `client.beta().sessions().create(...)` |
| PHP | `$client->beta->agents->create(...)` | `$client->beta->sessions->create(...)` |
| CLI | `ant beta:agents create` | `ant beta:sessions create` |
| curl | `POST /v1/agents` | `POST /v1/sessions` |

**The agent column** stands in for `ClaudeAgentOptions(...)` (`options` in TypeScript). The two differ in how often they run. An Agent SDK program constructs its options object for each run. A Managed Agents program creates the agent a single time, does the same for the environment (`client.beta.environments.create(...)` in Python), and points any number of sessions at that pair.

**The session column** stands in for `async with ClaudeSDKClient(...)` or `query(...)`. Creating the session is the first step, and the conversation then proceeds as events that your client sends and receives.

Notice the spelling patterns: Go uses `New` where C# uses `Create`, and Java and Rust chain method calls such as `beta().agents()`.

On Amazon Bedrock, parts of this migration guidance don't apply as written, so start with the Claude Managed Agents for Amazon Bedrock documentation.